The `gateway-tenants` secret in the Kubernetes tier of the Claude Agent SDK hosting cookbook holds the tenant map, which ties bearer tokens to the tenants that call the gateway. The map is a static string in this form:

```
token:tenant,token:tenant
```

Authentication runs through the `authenticate()` stub in `gateway/main.py`. The cookbook says to swap that stub for an identity provider (IdP) in order to derive the tenant from a real credential instead.